**Storing a compaction block without losing its tool record**

Code that saves a Claude API compaction block and rebuilds it with only some of its fields can silently lose mid-conversation tool changes. The rebuilt block passes without rejection, yet the API applies no tool changes, and the application has to declare them again in a `role: "system"` message. Returning the block exactly as received avoids this, because the recorded changes are then applied on every request containing it. The field to preserve is `tool_changes`, tied to the `inline-tools-2026-09-15` beta header. This concerns beta compaction (`compact-2026-09-04`) on models such as `claude-mythos-5-1`.